**Q: I'm new to data packs. What counts as an "operating metric" in the datapack-builder skill?**

An operating metric is a non-financial KPI (key performance indicator) or other piece of operational data. The datapack-builder skill in Anthropic's Investment Banking plugin collects these on Tab 5 of its Excel workbook, named Operating Metrics, and says that the contents depend on the industry. The items it lists for Claude are unit volumes, customer counts and locations; productivity metrics such as revenue per employee, per store or per unit; capacity utilization; market share; customer retention or churn rates; and industry-specific KPIs. Because the list is industry-dependent, the metrics on the tab can differ from one company's data pack to another's.